A startup's finance lead has three numbers for her market slide: today's market size, a growth rate and a future projection. Stacked as a plain list, they do not show that one leads to the next. For key metrics such as TAM (total addressable market), CAGR (compound annual growth rate) and projections, the formatting standards of the Pitch Agent pitch-deck skill in Anthropic's anthropics/financial-services repository suggest considering a display of the relationships between values rather than a static list.

Three devices are offered. Visual flow indicators are shapes such as arrows, chevrons and connectors that show progression. Size hierarchy means a larger font for primary metrics and a smaller one for labels. Spatial arrangement positions the elements to show logical flow. She could set the figures in sequence, enlarge the numbers, shrink their captions and join them with chevron shapes.